**Q: So the prompt improver in the Anthropic Console is a one-shot thing, right? It hands back a new prompt, and any further changes I make by hand?**

No, it is built for repeated rounds. Once the prompt improver generates a new prompt, you can give Claude feedback about what is and isn't working. After testing the result, you can return with more feedback and repeat the process until you are satisfied. Anthropic's October 14, 2024 announcement also says that the prompt improver can modify both the prompt and its examples based on arbitrary requests. The example Anthropic gives is asking Claude to change the prompt and examples so that they have JSON-formatted outputs instead of XML-formatted outputs.